**A colleague said the proofs behind Anthropic's Access Transparency log are custom math that we just have to trust. Is there anything public I can read to check?**

Your colleague is mistaken: the algorithms are published in RFC 9162 (https://www.rfc-editor.org/rfc/rfc9162). It defines the three pieces that the Access Transparency transparency log (beta) uses, namely the Merkle tree, the inclusion proof, and the consistency proof.

The Merkle tree yields the root hash that a signed checkpoint uses to commit to every entry so far. An inclusion proof shows that an event is in the log by reproducing that signed root hash. A consistency proof shows that the log served now still extends a checkpoint you saved earlier. You can compute both kinds of proof yourself from the log's hash tiles, since the Compliance API's proof endpoints are a convenience.